# Design note: a timeline view for a parent organization

This note describes an internal dashboard that shows how a parent organization's structure and its Centralized Management setup changed over time. The data comes from the Claude Compliance API feed at `GET /v1/compliance/activities`, and every activity used here carries `parent_organization_id`, which serves as the timeline key.

**Membership lane.** Arrivals come from `parent_organization_child_attached`, where `attached_organization_uuid` identifies the organization and `parent_organization_id` is the parent it joined. Departures come from `parent_organization_child_detached`, where `parent_organization_id` is the parent that the organization left.

Pairing an arrival with a departure relies on UUIDs. The departure's `detached_organization_uuid` is the field to prefer over the deprecated `detached_organization_id`. Events recorded before the UUID field existed lack it, however. The dashboard therefore stores both values in separate columns and marks a departure that has only the "org_01HX..." style identifier as unpaired.

**Setup lane.** Rows come from `parent_organization_centralized_management_setup_updated` and are labeled by `action`. The dashboard groups the ten values for display:

| Display group | `action` values |
|---|---|
| Lifecycle | `started`, `restarted`, `completed`, `abandoned` |
| Proposed administrators | `nominee_added`, `nominee_removed`, `nominee_role_changed` |
| Organizations | `child_joined`, `force_approved` |
| Other | `unspecified` |

The setup action `child_joined` stays in this lane. It is an `action` value of the setup activity, and the membership lane reads only the separate attached and detached types.

**Version bands.** Setup rows are shaded by `set_changed_at`, a date-time stating when the proposed administrators last changed as of that event. Rows that share a value belong to the same version of the proposed administrators and get the same band. The field is optional and nullable, so rows without it are drawn unshaded. Ordering along the timeline uses `created_at`, leaving `set_changed_at` to act only as a version marker.